**`BetaRunnableTool.of(GetWeather.class, ...)`: what the Java SDK fills in**

`BetaRunnableTool.of` receives an input class and a function, and the Claude Java SDK works out the rest for the beta tool runner, its helper for executing Claude's tool calls. From the class it derives the JSON schema, the input parsing and the tool name, which is the class name in snake case (`get_weather` here). It also marks the tool with `strict: true`, which enables strict tool use.

```java
BetaRunnableTool getWeather = BetaRunnableTool.of(
    GetWeather.class,
    input -> BetaToolResultBlockParam.Content.ofString("Sunny"));
```